**Q: I'm new to this and have to write the file that caps what our agent can reach on the network. What style of rule should I use in the openshell-policy quickstart?**

That file is the ceiling, `policy/profiles/<name>/ceiling.yaml`, which NVIDIA OpenShell calls a boundary policy. It states the most network access any session of one kind of agent may ever hold. OpenShell's prover, `openshell-prover`, compares each sandbox policy against it, so the `openshell-policy` quickstart in anthropics/claude-quickstarts advises writing it the way the prover can compare it.

In practice that means exact binaries, exact hosts, and `protocol: rest` with `enforcement: enforce`. Wherever a host serves more than you need, spell out explicit methods and paths as well.